# Decision guide: interpreting an empty message in a local session transcript

Claude Enterprise organizations can retrieve transcripts of sessions that ran on users' machines through the Compliance API's local session messages endpoint. Some messages come back with `"content": []` and a `provenance` object (the field that describes how content was captured) whose `type` is `content_unavailable`. What you can conclude depends on `provenance.reason`.

| `reason` | What happened | What to conclude |
| --- | --- | --- |
| `not_captured` | The turn has no available content. | You cannot infer that nothing was stored. |
| `client_aborted` | The client disconnected or canceled before the response finished. | The response was not captured. |
| `retention_elapsed` | The content is older than the retention period. | It aged out. |
| `oversize` | One message exceeded the per-message size bound. | The record is returned, without its content. |
| `cmek_key_revoked` | Reserved for content under an unavailable customer-managed key. | Not returned at present. |

**If the reason is `not_captured`,** label the turn as unavailable. Content that Anthropic's data-handling policies withhold from the Compliance API carries this same reason, and that can apply to a single turn in a session whose other turns are readable.

**If the reason is `client_aborted`,** you are looking at an assistant turn, since the reason is never used for user turns. Some output may already have streamed to the client before the cancellation, and the transcript holds none of it.

**If you suspect a problem with a customer-managed encryption key,** check the HTTP status. An unusable key, a revoked one for example, makes the endpoint answer 503 Service Unavailable, and it is not reported as `not_captured`. Keep a branch for `cmek_key_revoked` anyway for forward compatibility.

**If the reason is one you have never seen,** tolerate it and record the message as present but unavailable.